To tell which left-button browser action a tool call requests in the Claude beta Messages API, code can read `name`, which holds `left_click`, `left_click_drag`, `left_mouse_down` or `left_mouse_up`. In all four cases `toolset_name` is `"browser"`, `type` is `"tool_use"`, `input` follows the action's own input type, and `id` is a string fitting the pattern `^[a-zA-Z0-9_-]+$`. These objects are the tool use blocks, such as `BetaBrowserLeftClickToolUseBlock` and `BetaBrowserLeftClickDragToolUseBlock`.

```json
{
  "type": "tool_use",
  "id": "drag-2",
  "input": {
    "from": { "type": "coordinate", "x": 120, "y": 300 },
    "target": { "type": "coordinate", "x": 480, "y": 300 }
  },
  "name": "left_click_drag",
  "toolset_name": "browser"
}
```